**One task per thread, with short follow-ups**

Keeping separate tasks in separate threads is the advised way to organize requests in a channel. Within a given thread, later questions need little wording, since whatever has been said so far carries forward from reply to reply. The reason lies in how Claude Tag works: it regards everything in a thread as one continuing conversation.